Field recorders in a nature reserve capture birdsong, and volunteers query them through an assistant. Asking for species counts works. Asking for last night's owl recording produces an error, although the reserve's server logs show a successful reply.

The cause is the type of content. The assistant runs on Claude Managed Agents (beta), where a self-hosted sandbox worker wraps the reserve's MCP (Model Context Protocol) server as custom tools and posts each response as a `user.custom_tool_result`. MCP content that has no tool result equivalent surfaces as an error. Audio blocks are one example and resource links are another, so returning an MCP resource link to the clip would fail too.

The reserve's developer should check which tools return such content, then either leave them undeclared on the agent or change the server so they return something that has a tool result equivalent.